What happens to a Claude API cost review when the developer has no per-request token records to share? The review goes ahead on what the request-building code reveals, treated as an estimate. The gap itself also goes on the list of changes, since closing it sacrifices no output quality, which is what makes it a free win. The fix is to start logging `response.usage` on every request.